# How to Hand Claude a Task by Voice

Claude's voice mode, in which a user speaks with Claude inside a chat, can take on work such as writing a document, making a presentation or updating a spreadsheet. This ability is in beta. The steps below follow one task from request to finished file.

**Before starting.** Check the plan on the account. Anthropic offers the beta on the Pro, Max, Ultra and Team plans. Each task also counts toward usage limits, which is worth knowing before asking for several pieces of work.

1. **Start voice mode in a chat.** The task begins from a chat, and that chat is where the finished work will be opened later.
2. **Say what is needed.** The request is spoken. It can ask for something new, such as a presentation or a written document, or for an update to a document, presentation or spreadsheet.
3. **Keep talking.** The conversation can carry on while Claude works on the task.
4. **Listen for the results.** Claude tells the user about the results during the conversation.
5. **Open the finished work.** The completed document, presentation or spreadsheet is opened in the same chat.

Steps 4 and 5 are two separate things. Claude's account of the results comes as part of the conversation, while the work itself is something the user opens in the chat where voice mode was started.